**Making an approval rule act on a model's rating**

A model has rated a pull request `low` risk, and an approval rule should respond to that rating. In Claude Approvals (a public beta on Team and Enterprise plans), the rule does so through a comparison in its condition: the classifier's name, then the value to match. For a custom classifier defined in the folder `change_risk`, whose model picks among `low`, `medium`, and `high`, the condition that holds for a `low` answer is:

```yaml
if: "repo/change_risk = low"
```